**Syntax constraints on `x-mcp-header` values**

An `x-mcp-header` value names the `Mcp-Param-{name}` HTTP header into which a Model Context Protocol (MCP) tool parameter is mirrored on the Streamable HTTP transport. Specification 2026-07-28 puts these requirements on the value:

- It MUST NOT be empty.
- It MUST match HTTP field-name token syntax (`1*tchar`, RFC 9110 Section 5.1).
- It MUST NOT contain control characters, including carriage return (CR, `\r`) or line feed (LF, `\n`).
- It MUST be case-insensitively unique among all `x-mcp-header` values in the `inputSchema`.